**Worked example: preparing a second Helm install of a Claude Enterprise MCP tunnel**

A team's first install runs the default `gateway.replicaCount` of 2. Three tunnel clients is the maximum across all installs, so the second install gets a count of 1. It keeps the same tunnel ID, domain, and routes. Here the only route is `search`:

```yaml
gateway:
  replicaCount: 1
  config:
    routes:
      search: http://10.0.12.7:9000
    upstream:
      allowed_ips:
        - 10.0.12.7/32
```

That route, the minimum of one that a stack needs, follows the rules. Its name stays within lowercase letters, digits, and hyphens, and its URL is `scheme://host:port` without a path. An `https://` URL would have required `include_system_cas` or a mounted `ca_file` in the proxy settings. `allowed_ips` replaces the default private ranges, and the narrowest IPv4 range covering the server guards against server-side request forgery.

Next, the engineer stores the new connect token in the second cluster:

```bash
kubectl create namespace mcp-tunnel
(
  printf 'Connect token: '; read -rs TOKEN; echo
  [ -n "$TOKEN" ] && printf %s "$TOKEN" |
    kubectl -n mcp-tunnel create secret generic tunnel-connect \
      --from-file=connect-token=/dev/stdin
)
```

Two messages appear: `AlreadyExists` for the namespace, which a removed install left behind, and `secret/tunnel-connect created`. Running `kubectl -n mcp-tunnel get secrets` shows only the Secret just made, so the error is harmless and work continues. Had an older Secret from the removed install been listed, setup would keep a certificate authority (CA) found there. The engineer would then have repeated the step under another install name and deleted the new `tunnel-connect` from the old namespace.